**What's the client class called in Claude's Java SDK?**

*Total beginner. I typed `ClaudeClient` and nothing came up. What should I be typing?*

The names start with "Anthropic" rather than "Claude". The Claude API Java SDK has two client classes, `AnthropicClient` and `AnthropicOkHttpClient`, and their imports begin with `com.anthropic.client` / `com.anthropic.client.okhttp`. Importing both packages makes both names available:

```java
import com.anthropic.client.*;
import com.anthropic.client.okhttp.*;
```

Request and response classes are stored elsewhere. Types for `client.messages()` come from `com.anthropic.models.messages`, and types for `client.beta().messages()` come from `com.anthropic.models.beta.messages`, so expect further imports once you start building requests.